A logistics company's route-planning agent handles most days well, but the team wants it to be able to consult another model partway through a hard scheduling problem. A developer's first draft puts that consultant in the same list as the agent's helpers.

Claude Managed Agents (beta) calls this consultant an advisor: a model the agent consults mid-turn. On the `multiagent_20261001` type, it has its own member in the agent's `multiagent` block:

```text
advisor: {"type": "enabled", "model": ...}
```

The advisor's model goes in `model`. On this type the advisor is only ever the `advisor` member. It is never a `{"type": "advisor"}` entry in `subagents.predefined_agents`, the roster of agents that take delegated tasks, so the developer moves it out of that list. Advisor models are not available on Amazon Bedrock.